"Can't we just scramble the string and ship it?" asks the co-founder of a dog-walking scheduler whose iPhone build still contains this line:

```swift
ClaudeLanguageModel(name: .sonnet5, auth: .apiKey("YOUR_API_KEY"))
```

They should not ship it. In Claude for Foundation Models, the beta Swift package that brings Claude to Apple's Foundation Models framework on the OS 27 betas, `.apiKey` takes a Developer API key scoped to one workspace and is meant only for development. Anyone can extract the key from a shipped app and make requests billed to the company's account.

Before release, the team switches to one of two modes. `.appAttest(clientID:)` needs no back end, because each installation proves it is a genuine build; it requires a physical device. `.proxied(headers:)` sends requests through the team's own server, which adds the credential. The key remains useful in the Simulator, where App Attest doesn't work.